**The shorter Add secret form (Admin and User roles)**

The shorter **Add secret** form is what people with the Admin or User role on a Team or Enterprise plan see when they add a network secret to their own Claude Code cloud environment. A network secret is an API key or token stored on the environment so Claude can call that API. This form takes one secret for one host. Its **Host** field accepts a single name such as `api.example.com` and doesn't accept a `*.` wildcard. For a shared environment, these roles have to ask an Owner to add the secret.